# Code review: tool wiring in a Spring AI Java MCP weather server

**Context.** The change adds the application class for a Java Model Context Protocol (MCP) server built with Spring AI, along with a short client test. The server uses protocol version 2025-11-25, which clients restricted to 2026-07-28 cannot connect to. Its `WeatherService` has two `@Tool` methods: `getWeatherForecastByLocation(double latitude, double longitude)` and `getAlerts(String state)`.

**Submitted application class**

```java
@SpringBootApplication
public class McpServerApplication {

	public static void main(String[] args) {
		SpringApplication.run(McpServerApplication.class, args);
	}

	@Bean
	public ToolCallbackProvider weatherTools(WeatherService weatherService) {
		return MethodToolCallbackProvider.builder().toolObjects(weatherService).build();
	}
}
```

**Comment 1: approved.** The `weatherTools` bean passes the service to `toolObjects`. `MethodToolCallbackProvider` then turns the methods marked `@Tool` into the callbacks that the MCP server acts on.

**Submitted test call**

```java
new CallToolRequest("get_forecast", Map.of("lat", 47.6062, "lon", -122.3321))
```

**Comment 2: change requested.** Neither the tool name nor the argument keys match the service. Clients of this server address a tool by its Java method name and label each argument with the parameter name. The corrected request is:

```java
new CallToolRequest("getWeatherForecastByLocation",
    Map.of("latitude", 47.6062, "longitude", -122.3321))
```

For the same reason, an alerts request names `getAlerts` and uses the key `state`.

**Comment 3: note for the README.** Tell readers how to produce the artifact that the test launches. The command is `./mvnw clean install`, and its output, `mcp-weather-stdio-server-0.0.1-SNAPSHOT.jar`, appears inside `target`.